**Q: Do people talk to Claude differently when they want code or a document built?**

They did in Anthropic's AI Fluency Index (February 2026). Of the Claude.ai conversations sampled, 12.3% involved artifacts, a term covering code, documents, interactive tools and other outputs. Users in those conversations were more directive.

Compared with non-artifact conversations, they were more likely to clarify their goal (+14.7 percentage points), specify a format (+14.5), provide examples (+13.4) and iterate (+9.7). The report grouped these behaviors under the themes of "description" and "delegation." It also found that the extra direction did not come with more evaluation of the output, which actually declined.